**Access to models that normally require data retention**

Certain models on Claude Platform normally require data retention. For a platform that offers Enterprise Frontier Safeguards (EFS), one feature of a customer's approval lets that customer's traffic use those models. The platform checks it by retrieving the profile with `GET /v1/user_profiles/{id}` and looking in `programs.efs.features`, the field describing what the approval covers. The relevant `status` reads either `active` or `inactive`, and the key that holds it is `data_retention_exemption`.